The web front end of a tabletop RPG campaign generator now shows a maintenance banner and sends no more messages. Some world-building agents could still be in the middle of a long turn, and the developer doesn't want to guess.

Self-hosted Claude Managed Agents deployments can check directly. In a second terminal that points to the self-hosted server, the developer runs:

```bash
ant beta:sessions list --status running
```

She repeats the command until no session is running. If one session doesn't finish, she interrupts the agent. Clients have to be stopped first, and the check comes ahead of stopping sandboxes for the upgrade. It's the same on Kubernetes and on Docker Compose, where the first terminal stays reserved for the `kubectl` or Compose commands.